**Q: I assumed TTFT stops the clock as soon as Claude starts thinking, and that every app should track it. Is that right?**

Neither part matches how the `/claude-api latency-optimize` workflow uses the term. Time to first output (TTFT), also called time to first visible output, measures how long until the first text or tool call appears, after any thinking. Thinking time therefore falls inside the measured wait.

It is also not the right metric everywhere. TTFT is best when someone watches the response stream. In an app that doesn't stream, first-output timing means little until the app does stream. If you choose TTFT for such an app anyway, the workflow uses your choice and says plainly what the measurement can and can't show.